Everything but Mythos describes one platform's coverage for holding thinking blocks valid once the API has compacted older messages into a summary. Claude Haiku 5.5, Claude Sonnet 5.5 and 5.6, Claude Opus 5.5 and 5.6, and Claude Fable 5.1 and 5.2 are all supported, seven in total. Claude Mythos 5.1 and 5.2, which the Claude API does support for this beta, are not listed. This is how compaction and preserved thinking is offered on Claude Platform on AWS, through the Messages API.